**How do I unshare a legacy chat artifact on Team or Enterprise?**

*I've used Claude for a while and remember an "Unpublish" button from my Pro account. I'm now on a Team plan and shared a chat artifact with "Share & copy link." Where's the equivalent?*

"Unpublish" belongs to published chat artifacts on Free, Pro, Max, and Ultra plans. For a legacy artifact (one made in a chat) that you shared on a Team or Enterprise plan, the control is called "Unshare," and it takes two clicks:

1. In the artifact's upper right corner, click "Share."
2. When the Artifact shared modal appears, click "Unshare."

Only the person who created a legacy artifact can unshare it, so you need to be its creator to do this.